A freelance developer has a client project starting Monday and wants a working codebase he can copy and build on. Browsing GitHub, he lands in the `demos` directory of anthropics/claude-code-playground, a repository maintained by the Anthropic DevRel team, and wonders whether to fork one of the entries as his base.

The demos are the wrong place for that. Their README states that they are not starter templates to fork. They exist for a different reason: to show what Claude did and how the DevRel team prompted it, pairing each result with the story of how it was made.

For starter templates, the README sends readers to another repository, anthropics/claude-quickstarts, at `https://github.com/anthropics/claude-quickstarts`. The developer should look there for his starting code and read the playground demos for their results and prompts.